Updating a credential for an outside service, changing the plugins that get loaded, editing GitHub repositories, adjusting allowed and blocked domains, and rewriting instructions can all be done to a Claude Tag Bundle (a named set of access for Claude in Slack) from code. So can attaching it to a Slack channel or workspace and detaching it. Those operations belong to the Claude Tag API, a beta open to Claude Enterprise organizations alone. Deletion is possible only in claude.ai, which is also where an organization owner or Claude Tag admin creates the Bundle.